Three questions come up while automating Claude's access in Slack. What governs attaching a Bundle (a named set of access) to a channel or workspace? Which rules does the text have to follow? Is this Bundle one that the API can change at all? The answers are grouped as the Claude Tag Bundle rules and limits, which apply to work done with the Claude Tag API (beta, Claude Enterprise organizations only).